Sam, an operations engineer, restricted Claude in Slack to signed-in colleagues last week. This morning Claude answered an automated alert in the incidents channel, and he suspects the restriction has failed.

The alert's text contained `@Claude`, and the behavior is expected. The Claude Tag access toggle, named **Restrict to roles with Claude Tag access** on the Enterprise plan and **Restrict to your organization** on the Team plan, covers messages that people send themselves. Posts from apps, bots and workflows fall outside it. Even with the toggle on, Claude can still reply to an app, bot or workflow post that includes `@Claude`. When Sam reviews what can reach Claude in a channel, he should check the automated posts that contain the mention along with the people who are allowed to use it.